`claude -p`, the non-interactive mode of Claude Code, doesn't always exit the moment Claude answers. Once Claude has finished its turn and stdin has closed, the run can stay open to wait for background work that Claude started. That work includes background commands, background subagents and workflows, Monitor watches, and pending `/loop` wakeups. By default, Claude Code stops background work 10 minutes after Claude's most recent turn, with exceptions for a pending self-paced `/loop` wakeup and a background command from the main conversation.